# Porting checklist: from the Anthropic SDK to raw HTTP and the `ant` CLI

Rewriting a Claude Managed Agents integration as hand-built HTTP requests removes a convenience that is easy to overlook. Managed Agents is in beta, and the SDK was attaching beta headers for you. Work through this list before the SDK version is retired.

1. **Inventory the namespaces the old code used.** Anything under `client.beta.agents`, `client.beta.environments`, `client.beta.sessions`, `client.beta.vaults`, `client.beta.deployments` or `client.beta.deployment_runs` was getting `managed-agents-2026-04-01` from the SDK. The matching raw requests, such as `POST /v1/agents` and `POST /v1/sessions`, now have to carry it themselves.

2. **Keep memory store requests apart.** A helper that stamps `managed-agents-2026-04-01` on every outgoing request will break them. Memory store endpoints use `agent-memory-2026-07-22`, and a memory store request that arrives with both values is answered with a 400.

3. **Add the header to session file listings.** A session is one run of an agent, and its files are listed by filtering on `scope_id`. Over raw HTTP, that request must include this line:

   ```
   anthropic-beta: managed-agents-2026-04-01
   ```

4. **Check shell steps that use `ant`.** The command-line form of the same listing takes the value as a flag, which you have to add:

   ```bash
   ant beta:files list --scope-id "$SESSION_ID" --beta managed-agents-2026-04-01
   ```

Items 3 and 4 are not a side effect of leaving the SDK. The session-scoped listing needs the value passed explicitly in SDK code as well, so correct old code already contained it.